A sample Semgrep rule that attendees can adapt for their own code, along with a ranked list of each place a flaw lives in a practice app, is among the takeaways Anthropic promises from one of its security workshops. The others are a fix workflow ending in a tested, reviewed pull request, a repeatable method for checking, ranking and assigning a scanner backlog, and a threat model that can be corrected and reused on every scan. Anthropic lists these outcomes for "Claude for Security Leaders, Level 2."